**Q: `search-discovery` vs. `purchase-research` in commerce-agents: what tools does each call?**

These two shopping flows in the anthropics/commerce-agents reference overlap heavily. Both call `search_products` and `get_product_details`, and both get `web_search` only when `enable_web_search` is set.

`search-discovery` stops there for read and write tools, and it presents results with `present_products` and `present_comparison`.

`purchase-research` adds `search_policies`, which it uses for buying guides. Its presentation tools are `present_guide`, `present_comparison` and `present_products`. The difference therefore comes down to two tools: `purchase-research` has `search_policies` and `present_guide`, and `search-discovery` lists neither. The commerce-builder plugin's `/add-commerce-flow` command wires these tools when you add either flow.